**Same feature, different model lists**

Claude Haiku 5.5 accepts a mid-conversation effort change on Claude Platform on AWS and on Microsoft Foundry, yet it isn't among the models listed for Amazon Bedrock or `bedrock-runtime`. Gaps like this mean that moving a workload between providers calls for a check of the model as well as the platform. The feature in question, per-message effort, is in beta on the Claude API, Amazon Bedrock (with `bedrock-runtime`), Claude Platform on AWS, Microsoft Foundry, and Claude Models on Google Cloud, whether Anthropic managed or Google managed.